**Will updating my lead agent pull in newer workflow agents?**

Not if the request leaves the agent list out. In Claude Managed Agents, which is in beta, referenced agents stay on the versions already pinned until an update sends the list. This holds for agents that a workflow may use and equally for agents that the lead delegates to directly. So a change elsewhere in the lead's configuration leaves those versions alone as long as the update omits `predefined_agents` under `workflows` and `subagents`. These settings come with the `multiagent_20261001` type, which Amazon Bedrock doesn't accept.